Midway through the morning, a records specialist forwards a screenshot to her agency's desktop support queue. Claude Desktop, which her agency has connected to Claude for Government, is displaying a message about aging servers, and she wants to know what it means.

Claude Desktop has two forms of this message. One is a notice that says "Claude may stop connecting to some older servers". The other is a window titled **Some servers may need an update**. In either form it is an advance warning: it alerts the agency ahead of time that Claude may stop connecting to some older servers.

The support technician can tell the specialist that she is looking at a warning. The follow-up belongs with the IT administrator who deploys Claude Desktop, who follows the Claude for Government guidance titled "Notice about older servers".